**Whose credit balance pays for a Linked billing request?**

*Ours or the customer's? And what if they're invoiced?*

Look at the organization being billed. Linked billing is a beta feature of Claude Platform OAuth that lets an app bill Claude API requests to a customer's linked Claude organization, and you can be on either side of it. When your app bills a customer, the customer's organization is the one whose account matters. When another company's app bills you, it is your own organization.

Credit purchased in the Claude Console for the billed organization is able to cover these requests. If that organization is on invoiced billing, the requests are invoiced to it. Not every kind of credit qualifies: some promotional credits from Anthropic can't pay.